After years of hand-assembling JSON strings for web services, the lone programmer at a veterinary clinic wants a tidier way to have Claude draft aftercare notes from C#. The Anthropic C# SDK replaces that string work with typed objects. Each call follows one pattern: fill in an instance of a `Params` class, hand it to the matching client method, and get the answer back already deserialized into a C# class. For messages, `client.Messages.Create` accepts a `MessageCreateParams` and gives back a `Task<Message>`, so awaiting it yields a `Message`.

```csharp
using Anthropic;
using Anthropic.Models.Messages;

AnthropicClient client = new();

MessageCreateParams parameters = new()
{
    MaxTokens = 1024,
    Messages = [new UserMessageParam { Content = "Draft aftercare notes for a dog's dental cleaning" }],
    Model = Model.ClaudeOpus5_6,
};

Message message = await client.Messages.Create(parameters);
```